Priya recently became a Lead of a Model Context Protocol (MCP) Working Group, the kind of group that produces SEPs, implementations and code. Out of caution she calls a formal vote on everything, including small routine items, and members have started to groan whenever a poll appears.

The default she needs is lazy consensus. SEP-2149, "MCP Group Governance and Charter Template" (a Process SEP created 2025-01-15, status Final), makes lazy consensus the default way MCP groups decide things. Under it, a decision is handled through an announcement and a deadline, and blocking rights remain for substantive concerns. Voting is reserved for contested or high-impact decisions.

Priya can move routine matters to lazy consensus and hold votes only when a question is disputed or carries high impact. SEP-2149 is preserved as a historical record of the accepted design, so later changes are not reflected in it.